The CSV before-and-after example for Agent Skills shows a `description` field in `SKILL.md` being improved for triggering. The starting version is three words long, and the improved version lists capabilities and states when to use the skill:

```yaml
# Before
description: Process CSV files.

# After
description: >
  Analyze CSV and tabular data files — compute summary statistics,
  add derived columns, generate charts, and clean messy data. Use this
  skill when the user has a CSV, TSV, or Excel file and wants to
  explore, transform, or visualize the data, even if they don't
  explicitly mention "CSV" or "analysis."
```